A florist named Ines has described her shop as forest green and cream, but she can't tell whether those colors will look right on an actual report. The brand-style skill in Anthropic's Small Business plugin handles this with a preview before saving. It has Claude render a small sample page as an HTML artifact in the plugin's house style, defined in `shared/artifact-style.md`, with the candidate brand applied. The sample holds a title, one stat tile, a short table and a status pill, so Ines sees the look on real components rather than a color swatch. Claude is to ask a single question: "Match?" If she answers "darker green" or "less cream," Claude applies the change and previews again. The skill explains why: "This loop is cheap; a wrong brand on every future page is not."